**Bringing old web conversations into the desktop app**

A training coordinator is moving her agency's staff from the browser version of Claude to the desktop app. People keep asking what happens to their earlier chats and projects, and she has been answering by email one at a time.

An administrator can turn on **Show the Claude for Government Web import banner**, under Appearance on the **Config** page of Claude for Government. It shows a banner on Claude Desktop's home screen inviting members to import their conversations and projects from Claude for Government Web. The setting is Off by default and applies to Claude Desktop 2.9939.2 or later; earlier versions ignore it. Members see the banner only in organizations where Anthropic has enabled the import, so turning on the switch alone does not guarantee it appears.